**My outcome criteria are two sentences long. Do I really have to upload them?**

*Every `user.define_outcome` example I've seen for Claude Managed Agents points at a `file_id`. For something this short I'd rather inline it, or skip it.*

Inlining works, but skipping doesn't. In the Managed Agents beta, `rubric` is a required field of the `user.define_outcome` event, which states a goal for the session. It comes in two forms: `{type: "text", content}` for inline text, and `{type: "file", file_id}` for a file reference. Short criteria fit the text form:

```json
{
  "type": "user.define_outcome",
  "description": "Write a changelog for the repository",
  "rubric": {
    "type": "text",
    "content": "Every merged change is listed. Entries are grouped by component."
  }
}
```

With the file form, the same field would read `{ "type": "file", "file_id": "file_01..." }`.